To save effort, the developer of a spreadsheet-migration tool caches one verdict per tool name: if the agent's first shell command went through, the interface labels the shell "approved" for the rest of the session. Later a shell command is refused and the label is wrong.

The tool runs on Claude Managed Agents with the `auto` permission policy, which decides call by call. The server weighs the call's input and the session's content up to that moment, so two calls to the same tool may be handled differently. Every call ends in exactly one of three outcomes:

- **Runs:** the server determined it safe.
- **Denied:** the server evaluated it as high-risk, and the tool does not run.
- **Pauses:** the server reached no determination and waits for a `user.tool_confirmation` event.

The interface should drop the cache and read `evaluated_permission` (`"allow"`, `"deny"` or `"ask"`) on each `agent.tool_use` event.